**Sharing a Claude project with a whole list of colleagues**

*I need to give 20 teammates access to my project. One at a time?*

You can add them in bulk. On Team and Enterprise plans, open the project and click "Share project" to the right of the project name. Add individual members by name or email address, or copy and paste a list of email addresses. Select a permission level for each member, either "Can view" or "Can edit," then click "Share" to send the invitations. Sharing is with other users in your organization, and two exceptions apply: it's unavailable if your admin has turned off project sharing, and projects in the new version of projects (beta) can't be shared.